For the sixth week running, Hannah is reporting on the same always-on recruitment campaign for a nursing school. She is tired of thinking about setup each time: which data to use, which instructions to give, and when the recap should run.

When a campaign gets reported on every week, the fitting step is to create a Claude Cowork project from the working folder. The working folder is the folder on her machine holding the platform exports, the campaign brief, and the last recap deck, and Cowork writes its output there too. Turning it into a project keeps three things attached: the data sources, the instructions, and the scheduled runs.

Hannah creates the project from her campaign's performance folder. She can then set up the weekly run by typing /schedule in the prompt or opening Scheduled in the Cowork sidebar.